**Q: I opened the Java quickstart for building an MCP client expecting to construct the client object by hand, and it's all Spring config. Am I in the wrong place?**

For hand-built clients, yes. The Java quickstart in the Model Context Protocol (MCP) "Build an MCP client" tutorial is a demo that relies on Spring AI's MCP auto-configuration and boot starters. You add a starter dependency and supply configuration, and the starter creates the MCP clients.

To create sync or async MCP clients manually, use the MCP Java SDK Client documentation at https://java.sdk.modelcontextprotocol.io/, which covers both kinds. Keep in mind that the quickstart client uses MCP protocol version 2025-11-25 and cannot connect to servers that accept only 2026-07-28.